# How to build the company tables in a competitive-analysis deck

The competitive-analysis skill in Anthropic's anthropics/financial-services repository specifies the company tables that Claude puts into a competitive landscape deck. They appear in Steps 3, 6 and 7.

**1. Profile the target company (Step 3).** Build a metric-and-value table with seven rows: revenue, growth, gross margin, profitability, customers, retention and market share. If the company has several segments, add a breakdown with one row per segment showing revenue, revenue YoY (year-over-year change), share of revenue, EBITDA (earnings before interest, taxes, depreciation and amortization), EBITDA YoY and margin. Note corporate costs if they apply.

**2. Give each competitor two tables (Step 6).** The metrics table carries the same seven rows as the target profile plus market cap. The qualitative table follows this template:

```
| Category | Assessment |
|---|---|
| Business | What they do (1 sentence) |
| Strengths | 2-3 bullets |
| Weaknesses | 2-3 bullets |
| Strategy | Current priorities |
```

**3. Set the companies side by side (Step 7).** Put companies in columns and dimensions such as scale, growth and margins in rows. Every cell holds a three-dot rating together with the actual figure. The skill illustrates the format with placeholder companies:

```
| Dimension | Company A | Company B | Company C |
|---|---|---|---|
| Scale | ●●● $160B | ●●○ $45B | ●○○ $8B |
| Growth | ●●○ +26% | ●●● +35% | ●●○ +22% |
| Margins | ●●○ 7.5% | ●○○ 3.2% | ●●● 15% |
```

In that sample a different company holds the ●●● rating on each row: Company A on scale, Company B on growth and Company C on margins.